**Telling issue types apart in Canopy**

A lightning bolt stands for an Epic, a bookmark for a Story and a bug icon for a Bug. Task and Sub-task share the checkbox symbol, with the Sub-task version drawn smaller. The app's icon library is Lucide React, used with a 2px stroke at 20px unless the 16px small or 24px large size applies. These choices are laid down for Canopy, a JIRA-like project management app, in `prompts/canopy/BUILD_PLAN.md`, the build plan held in Anthropic's archived repository `riv2025-long-horizon-coding-agent-demo`.